During review of a ski resort's snow-report generator, someone notices that the Java listener has one way out, taken when the agent rests after finishing its work. Nothing covers a session that is ended outright, and a watchdog timer was proposed as a patch.

Claude Managed Agents reports that case in the event stream. A loop written with the Anthropic Java SDK should have two exits. One is an idle event whose stop reason is not `requires_action`, the reason that means the session is waiting on the client. The other is `event.isSessionStatusTerminated()`:

```java
for (var event : stream) {
    if (event.isSessionStatusIdle()) {
        if (!event.asSessionStatusIdle().stopReason().isRequiresAction()) break;
    } else if (event.isSessionStatusTerminated()) {
        break;
    }
}
```

Here `stream` comes from `client.beta().sessions().events().streamStreaming(session.id())`, and the for-each form needs SDK 3.3.0 or later. Error events are not a third exit, because work can stay open after one.